**Choosing the new limit and skipping the approval email in Claude Enterprise**

A member who asks for a higher spend limit doesn't name a figure, so the approving admin decides it and must send it as `amount`, a non-negative integer decimal string in minor units. Anthropic emails the member about the approval by default; an admin whose own system handles that message can turn the email off with `suppress_notification: true`. Omitting `period` results in `"monthly"`. These fields form the body of `POST /v1/organizations/spend_limit_increase_requests/{spend_limit_increase_request_id}/approve` in the Claude Enterprise Admin API, a public beta for Enterprise organizations that have usage credits enabled.